**Q: We're mapping Compliance API events into our own schema. What do we get for commands being added, removed or swapped out, and can we rely on the command's name being there?**

The activity feed at `GET /v1/compliance/activities` has these types:

- `claude_command_created`: a command was created
- `claude_command_deleted`: a command was deleted
- `claude_command_replaced`: a command was replaced

All three have the same shape, with an `actor` plus `command_id` and `command_name`. Don't rely on the name or the ID. Both fields are optional and nullable, so your parser has to accept records where either one is absent or null. You can narrow the feed to these types with the `activity_types[]` query parameter, which cannot be combined with `exclude_activity_types[]`.